The `/ip-legal:takedown` skill, part of the ip-legal plugin in Anthropic's claude-for-legal repository, has a `--counter` mode that drafts a DMCA counter-notice under 17 U.S.C. §512(g)(3). Its primary output is written to this path:

```
<matter-folder>/takedown/<slug>/counter-notice-v<N>.md
```

The file holds the counter-notice content in a form meant for submission through the service provider's counter-notice intake. The skill tells Claude to present that content in chat as plain text for review before committing it.